**Q: Is there a decision rule for how far Access Transparency reaches once a customer-managed key goes on?**

Yes. Attaching a customer-managed encryption key (CMEK) can turn on Access Transparency, Anthropic's record of human access to your data. Go down this list and stop at the first case that fits:

1. **You offer Enterprise Frontier Safeguards to your customers.** For the organization that carries their traffic, attaching a key doesn't enable it organization-wide. It turns on for one workspace at a time.
2. **You use Claude Platform, Claude Platform on AWS, or Claude Models on Google Cloud (Anthropic managed).** It turns on only for the workspace that you attach the key to.
3. **You use Claude Enterprise.** It turns on for your whole organization, but content in claude.ai isn't covered.

Order matters, because an earlier match overrides the later cases.